**How to start a browser driver class in TypeScript**

This procedure sets up a custom driver for Claude's browser use tool with the Anthropic TypeScript SDK, where the browser toolset class is in beta. A driver is the class that carries out Claude's browser actions.

1. Import `BetaAbstractBrowserToolset20260801` and `ToolError` from `@anthropic-ai/sdk/helpers/beta/toolsets`. That path also holds the types `BetaBrowserNavigateResult`, `BetaBrowserToolsetOptions`, `BetaScreenshotResult`, `BetaToolsetCallContext`, and `BetaURLContext`.
2. Take the input types `BetaBrowserNavigateInput`, `BetaBrowserScreenshotInput`, and `BetaBrowserLeftClickInput` from `@anthropic-ai/sdk/resources/beta`.
3. Extend the base class and hand the required state report to `super()` as the `browserState` option. It is a function returning all open tabs and the changes since the last report.
4. Accept the remaining options as `Omit<BetaBrowserToolsetOptions, "browserState">` and spread them into the same call.
5. Declare each action as `protected override async`, context first and input second. Names stay in snake_case, so the click member is `left_click`.

`Backend` below is your own wrapper around a browser automation library:

```typescript
class MyBrowser extends BetaAbstractBrowserToolset20260801 {
  constructor(
    private backend: Backend,
    options: Omit<BetaBrowserToolsetOptions, "browserState"> = {}
  ) {
    super({
      ...options,
      browserState: () => ({
        tabs: backend.tabs().map((tab) => ({
          tab_id: tab.id,
          title: tab.title,
          url: tab.url,
          active: tab.id === backend.active
        })),
        state_changes: backend.drainChanges()
      })
    });
  }

  protected override async left_click(
    ctx: BetaToolsetCallContext,
    input: BetaBrowserLeftClickInput
  ): Promise<void> {
    await this.backend.click(input.target, input.tab_id);
  }
}
```

Each member forwards its work to the backend, as `left_click` does here.